`tool_changes` can, in rare cases, be missing from a compaction response even though the messages it summarizes added or removed tools. When that occurs in an Anthropic Go SDK tool runner conversation, the model goes back to the tools listed in `Params.Tools`, and the runner does not detect it. If the change still matters, repeat it after that compaction with `AddTools` or `RemoveTools`, both part of the `inline-tools-2026-09-15` beta.

```go
// after the compaction
runner.AddTools(dbQueryTool)
```